**We build on Amazon Bedrock. I thought Claude Managed Agents was a Claude API exclusive, and maybe already out of beta for some models. What's the status?**

Both impressions need correcting. Claude Managed Agents is offered on four platforms: the Claude API, Amazon Bedrock, Claude Platform on AWS, and Claude Models on Google Cloud (Anthropic managed). Its status is beta on each of them. Your choice of model doesn't change that either, since Managed Agents is in beta on every model, whether you pick `claude-opus-5-6`, `claude-sonnet-5-6` or `claude-haiku-5-5`. Keep in mind that on Bedrock and the other two cloud platforms, some features and session behavior differ from the Claude API.